**Q: Someone mentioned there's a helper for making Claude skills. What is it, where do I get it, and how do I start it?**

That is skill-creator, itself a skill, which helps you build skills and iterate on them. Anthropic's Complete Guide to Building Skills for Claude lists two ways to get it: in Claude.ai it is available via the plugin directory, and for Claude Code it comes as a download. You invoke it by asking for it in a prompt. The guide's wording, with a placeholder for your own use case, is:

```
Use the skill-creator skill to help me build a skill for [your use case]
```